**Which lines are facts and which are orders**

Diego runs a dog-grooming business and codes its booking tool on weekends. He has notes on everything Claude should know for pickup messages, but he isn't sure how to phrase them in his Claude Platform prompt.

The wording depends on the part. Context (what the reply is for, where it goes, who reads it) is stated as facts. Output format (what the reply looks like) and constraints (what it sticks to or omits) are written as instructions. Any instruction whose purpose Claude couldn't guess gets its reason.

```
This is a text from Wagtail Grooming to a dog's owner. Nobody checks it
before it is sent.

Write two sentences of plain text.

Don't mention a price, because the total is settled at the counter.
```

The price rule carries a reason since Claude couldn't work out its purpose alone.